A price-comparison agent on `claude-fable-5-1` read a shop page containing planted instructions. The developer cut that text out of the saved history, and now the Claude API rejects the conversation because a later thinking block "is bound to a different conversation."

The usual quick fix under preserved thinking is setting `thinking.block_binding.prefix_mismatch_behavior` to `"drop_block"` with the `thinking-binding-controls-2026-08-01` beta header. It is the wrong tool here, because `"drop_block"` leaves the thinking in the stored history. After removing injected text, a secret, or personal data, delete the invalid thinking by hand: the named block, plus every `thinking` and `redacted_thinking` block after it.

Manual removal fits two other cases. One is where the setting can't be sent. The other is when thinking is off (`"disabled"` or `"between_tools"`), since `"drop_block"` needs `"adaptive"`, which would turn thinking on and add output tokens.